`session_actor` is the `type` of the `created_by` object when an agent wrote a memory version through a memory tool. It appears in responses from List Memory Versions, the beta Claude API endpoint on Amazon Bedrock:

```json
"created_by": {
  "session_id": "sesn_011CZkZAtmR3yMPDzynEDxu7",
  "session_thread_id": "sthr_011CZkZVWa6oJjw1rgXZpnBt",
  "tool_use_id": "sevt_011CZkZHLu7fYzm1hXNPeRjv",
  "type": "session_actor"
}
```

`session_id` identifies the session (`sesn_...`), `session_thread_id` identifies the thread whose agent made the call (`sthr_...`), and `tool_use_id` is the `id` of the call's `agent.tool_use` event (`sevt_...`).